**Passing Zoom's endpoint URL check**

When a Bot Endpoint URL is saved in Zoom Marketplace, Zoom sends that endpoint an `endpoint.url_validation` request. The Zoom plugin's sample Team Chat bot (anthropics/knowledge-work-plugins) replies with status 200 and a JSON object of two fields, `{ plainToken, encryptedToken }`. The first is echoed from `req.body.payload`. The second is derived from the first, using the webhook secret token as the HMAC key:

```javascript
const encryptedToken = crypto
  .createHmac('sha256', process.env.ZOOM_VERIFICATION_TOKEN)
  .update(plainToken)
  .digest('hex');
```

In `routes/webhook.js`, the function that builds this reply is named `handleUrlValidation`.